The stateless `query()` function of the Python Claude Agent SDK, whose calls share no memory, fits three situations. One is a one-off research question where context doesn't matter and a quick answer is enough. Another is parallel processing of research tasks that are independent of each other. The third is any scenario where each query should begin with fresh context. Work that builds on earlier findings falls outside these cases.